**How do I call Claude Code from a shell script and get JSON back?**

Combine two flags. The first, `--print` (short form `-p`), makes Claude Code print its response without entering interactive mode. The second, `--output-format`, chooses the format of that print-mode output and accepts `text`, `json`, or `stream-json`.

```bash
# print the response without interactive mode
claude -p "query"

# same, with JSON output
claude -p "query" --output-format json
```

Keep `-p` on the command, because `--output-format` is a print-mode option. To get `text` or `stream-json` output, pass that value in place of `json`.